# Briefing: who emits and who reads in the Claude for Manufacturing plugin

In the Claude for Manufacturing plugin (GitHub repository anthropics/claude-plugins-official), a handoff contract is a file in `shared/contracts/` that fixes the shape of data passing from a producer to a consumer. A chain is a numbered sequence of skills. The table lists eight of the contracts.

| Contract | Producer | Consumer | Chain |
|---|---|---|---|
| `consolidated-dataset.md` | `data-consolidate` | Every data-dependent skill | 1, 3 |
| `ncr.md` | `ncr-writeup` | `root-cause-capa` | 2, 5 |
| `supplier-caused-flag.md` | `root-cause-capa` | `supplier-quote-request` | 5 |
| `downtime-record.md` | `breakdown-diagnosis` | `daily-production-report` | 4 |
| `variant-manifest.md` | `design-space-explore` | `trade-study-report` | None assigned |
| `pulse-day-record.md` | `morning-plant-pulse` | Operations dashboard's trend | 3 |
| `quality-register-record.md` | `ncr-writeup`, `root-cause-capa` | Quality Register dashboard | 2, 5 |
| `floor-layout.md` | `daily-production-report` (setup turn) | `daily-production-report` (every later run) | 3 |

Several rows need a note. The consolidated dataset has a second role beyond feeding every data-dependent skill: it is the mapping target for `custom-connector`.

The `root-cause-capa` skill stands on both sides of the table. It reads the nonconformance contract `ncr.md`, emits the supplier-caused flag, and is one of two skills that write quality register records.

Two contracts end at a dashboard. The pulse day record supplies the Operations dashboard's trend and is read by the next pulse run. The Quality Register dashboard is rebuilt on each run that writes a row.

The floor layout has the same skill at both ends. `daily-production-report` produces it in the setup turn, it is stored in the plant profile, and all later runs of that skill read it. The same skill also receives the downtime record in chain 4.